**Property descriptions in the `print_nutrition_info` schema**

The `description` of each property in `print_nutrition_info`, the custom Claude API tool from the Claude Cookbook's Python vision-with-tools recipe, states the unit and the basis of the number. All five values are per serving. Total fat, total carbohydrates and protein are in grams, cholesterol is in milligrams, and `calories` is the number of calories.

```python
"properties": {
    "calories": {"type": "integer", "description": "The number of calories per serving"},
    "total_fat": {"type": "integer", "description": "The amount of total fat in grams per serving"},
    "cholesterol": {"type": "integer", "description": "The amount of cholesterol in milligrams per serving"},
    "total_carbs": {"type": "integer", "description": "The amount of total carbohydrates in grams per serving"},
    "protein": {"type": "integer", "description": "The amount of protein in grams per serving"},
}
```